The same value, `"42"`, is written in two ways depending on where an undocumented parameter sits in a Claude API request made with the Anthropic Java SDK. As a header or a query parameter, it stays an ordinary Java string. As a body property, it is first wrapped with `JsonValue.from("42")` from `com.anthropic.core.JsonValue`. In every position the data must come from a trusted origin. The builder calls on a params class such as `MessageCreateParams` look like this:

```java
.putAdditionalBodyProperty("secretProperty", JsonValue.from("42")) // JsonValue
.putAdditionalQueryParam("secret_query_param", "42")               // string
.putAdditionalHeader("Secret-Header", "42")                        // string
```